**What do I do with redacted_thinking blocks?**

Q: New to extended thinking on the Claude API. One of my responses had a block of type `redacted_thinking` with unreadable data in it. Since nobody can read it, can my tool loop skip it and keep only the normal `thinking` blocks?

A: Keep both kinds. A `redacted_thinking` block isn't human readable, but it has to stay in the conversation history just like a `thinking` block when you use extended thinking with tools. Send it back unchanged and in its original position within the assistant turn. Python code that copies only blocks where `block.type == "thinking"` will lose the redacted ones, so handle both types or resend `response.content` whole. For display, you can print a placeholder for a redacted block, while the history you send to the API retains the block itself.